**Get Chat Project Usage (Claude API)**

Get Chat Project Usage is an endpoint in the Chat group of the Claude API's organization analytics. A caller sends it a GET request, and it responds with activity broken down by project for one given day. Results are paginated with a cursor, so a long list of projects is read in successive pages.

```
GET /v1/organizations/analytics/apps/chat/projects
```